Salespeople at a fleet-maintenance assistant company keep a spreadsheet of trucking firms they assume can have retained Claude prompts and responses stored in the company's own Google Cloud bucket. A developer wants an authoritative answer before setting up the next firm.

For Enterprise Frontier Safeguards (EFS), in beta (Preview on Google Cloud), the answer comes from Anthropic's eligibility list. A platform serving Claude Models on Google Cloud (Google managed) downloads that list and matches the end customer, here the trucking firm, against it. The developer also keeps the list's ID, which begins with `elst_`, because the call that creates the firm's user profile passes it as `eligibility_list_id`.

When a firm doesn't appear on the list, the platform asks its Anthropic account team about that firm.